**Create a bundle** is the Claude Tag dialog that starts a new bundle, a named set of access for Claude in Slack. An Owner or Claude Tag Admin opens it from **Organization settings > Claude Tag** by selecting the **Bundles** tab under **Claude's access** and clicking **Add**. It takes a **Name**, an optional **Description**, a **Color**, and an **Icon**, then **Create**. On the bundle's page, **Add** under **What's in it** offers **Connector**, **Repository**, **Domain**, or **Plugin**. Each item saves as soon as it's added, and a connector added there applies only where the bundle applies.